A policy analyst at a parks advocacy group is preparing testimony on city spending. She wants to look at what was proposed, what changed, which capital projects are on the books, and what borough presidents funded, and she'd like to do that work in Claude.

Six tools in Akil — New York City, the plugin that gives Claude read-only access to the city's public records, deal with budgets and spending:

```
akil_budget_changes
akil_budget_comparison
akil_budget_measures
akil_budget_proposal
akil_capital_projects
akil_borough_president_funding
```

Four of them share the `akil_budget_` stem, covering changes, comparison, measures and the proposal. The other two, `akil_capital_projects` and `akil_borough_president_funding`, match her remaining questions. Before any figure goes into her testimony, Akil's listing advises checking source references, reporting periods, coverage, and result limits.